# Five agents, sorted: a Claude Managed Agents exercise

For each agent, pick a multiagent setup in Claude Managed Agents (beta). A *roster* (`subagents.predefined_agents`) is a list of agents that receive well-scoped tasks. *Dynamic workflows* (`"workflows": {"type": "enabled"}`) let the agent start a background run of many agents in phases. Both settings belong to the `multiagent_20261001` type, which Amazon Bedrock doesn't accept.

**1. An agent that reformats one changelog entry.**
Neither. Simple and single-step agents have nothing to hand off.

**2. A tutoring solver that works one algebra problem per message.**
Neither again. It answers one question at a time, and no fan-out is needed to answer.

**3. A research assistant that takes one question at a time but splits the reading among copies of itself.**
A roster, with workflows disabled.

**4. A user asks for a lead agent supported by a test writer and a documentation specialist.**
A roster fits: its members can be specialists or cheaper workers with system prompts and tools of their own, and each works in a separate session thread that you can list and stream. The lead may also have an advisor. Because the user requested a team of helpers, workflows go on as well, unless that user has declined workflows or asked to keep the cost down.

**5. An agent that checks 90 product pages for broken specifications.**
Dynamic workflows. A session has room for 25 child threads at a time, and 90 pieces exceed that, so a roster would be forced to work in batches. Tasks above that limit always call for a run.

**Follow-up for cases 4 and 5.** Set a session budget whenever workflows are on, since every agent taking part in a run spends tokens. Budget amounts are in cents, so "2000" is $20 and "500" is $5.